Multi-source analysis, meaning analysis that draws on data from more than one system, is the stated purpose of a capability that one Claude marketplace listing calls semantic intelligence. By that listing's account, the capability understands a customer's metadata and how data relates across systems. The listing is for CData Connect AI, and it asserts that no other managed MCP (Model Context Protocol) platform is built with such intelligence.